The `metadata.user_id` field holds free text on Claude API requests, and its reach is limited. On a platform that has no user profiles (the records Anthropic uses to tell end customers' requests apart), all customer requests arrive under the platform's organization, and this field is the most that distinguishes them. An enforcement action triggered by one end customer can still apply to the entire organization in that setup.